**Q: Case studies eat a big chunk of my week. Has Anthropic said how much faster its own people draft them now?**

It has. Anthropic's January 26, 2026 article on how its marketers build with Claude reported that its Customer Marketing team drafted case studies in 30 minutes instead of 2.5 hours. Anthropic put the total saving at 10 hours per week. The 30-minute figure refers to drafting a case study. This was one of several team results that Anthropic listed to show that growth marketer Austin Lau, the main subject of the article, was not the only marketer at the company building with Claude.